**Q: I've built plenty of Zaps by hand. What workflow tooling does the Zapier connector expose to Claude, and is there anything for drafts or existing Zaps?**

There are tools named for both. The Zapier connector's listing in the Claude marketplace shows eight workflow tools:

```
create_workflow
get_workflow
list_workflows
update_workflow
enable_workflow
disable_workflow
run_workflow
import_zap_to_workflow
```

It also shows four tools for drafts:

```
create_workflow_draft
update_workflow_draft
run_workflow_draft
publish_workflow_draft
```

The one tool that mentions Zaps, Zapier's automations, is `import_zap_to_workflow`. Three verbs, create, update and run, appear in both a workflow form and a draft form, while publish appears only in `publish_workflow_draft`.